**We put an AI system into a device we sell under our own brand. My understanding is that this makes us the provider for that device under the EU AI Act. Does the ai-governance-legal plugin see it that way?**

Yes, that matches how the plugin's cold-start-interview skill explains it. The skill calls this role product manufacturer: you put an AI system into a product under your own name or trademark, and you are treated as the provider for the product. Because the skill assesses EU AI Act roles per AI system, that treatment attaches to this product, and your company may hold a different role, such as deployer, for other systems. The plugin's outputs are drafts for attorney review, so a lawyer should verify the classification.